**Provisioning the whole Claude apps gateway architecture on AWS**

Two passes of apply are used when the complete AWS architecture for Claude apps gateway is provisioned with Terraform from the reference example. The details of this two-pass apply are given in `terraform/README.md`. The files that do the provisioning are in the `terraform/` directory of the example, which the anthropics/claude-code GitHub repository keeps at `examples/gateway/aws`. Users are expected to adapt them to their own environment, as the example carries no production support.